An agent that needs passwords and access keys can be kept from ever seeing them if they are stored in a separate vault. Anthropic pairs that arrangement with a second separation: the isolated environment where the agent's work happens, called the sandbox, does not share a server with the agent loop. Both separations are part of the design of Claude Managed Agents.